**Our Helm values set `serverCertSecret`. The CA behind that cert expires soon. What procedure applies, and do I begin by generating the new CA?**

That value means you supplied a server certificate for your Claude Enterprise MCP tunnel, so the procedure you want is "Replace the CA of your server certificate". It is meant for installs where the server certificate came from you.

Generating the new certificate authority (CA) isn't the starting point. Prepare for the replacement first, which includes having a terminal with OpenSSL 3, access to each install, an Owner, and room for another CA under the tunnel's limit of two. Step one of the procedure itself is recording the old CA's fingerprint, which an Owner later uses to revoke the correct CA. Creating the new CA follows as step two.